**Can I number tabs by position, so the first is always `tab-1` and the rest shift down when one closes?**

Avoid that, because a `tab_id` needs to be a stable string. With Claude's browser use tool (`browser_toolset_20260801`), your application assigns the identifiers and reports them in the `browser_state` block, and Claude uses them to address tabs. The condition is that you don't reuse a `tab_id` while a tab with that identifier is still listed as open in an earlier result. Shifting positions would hand `tab-1` to a different tab while an earlier result still lists the old one under that name.

Any stable string works. Your automation library's page identifier is one option, and your own counter, incremented for each new tab, is another.